`stream.attachVideo(userId, quality)` is the Zoom Video SDK for Web method that produces a video element for a given user at a given `VideoQuality` level. In the Zoom plugin's video-rendering guide, the call is awaited, and the element it returns is then added by the app to a container in the DOM using `appendChild()`.

```javascript
const element = await stream.attachVideo(userId, VideoQuality.Video_360P);

const container = document.getElementById(`video-${userId}`);
if (container) {
  container.appendChild(element);
}
```